# Questions and answers: sign-in changes in Claude Desktop v4.23118.0

All four changes below shipped on 2026-11-05.

**Why did the API key option become unavailable on a shared computer?**
An organization setting can block other accounts on a computer, and this release extended its reach. After a member has signed in on that computer, the Claude API key and Console sign-in and the computer's own third-party setup are unavailable as well, for as long as the block lasts.

**What is the notice about a saved Claude Console sign-in?**
It appears in third-party (3P) deployments where a device profile sets `forceLoginOrgUUID`. The notice warns that the saved Console sign-in will stop working after a future update because its organization is not on the list. It displays the organization's ID so that it can be added, and it can be dismissed.

**Why does a newly exported profile contain an extra key?**
Profiles exported from Setup with Deployment mode set to Third-party only began to set `disableDeploymentModeChooser` too. The key is there so that earlier versions of the app also hide Claude.ai sign-in.

**Does signing in to a gateway show anything new?**
In 3P deployments, yes. Where a person signs in to a gateway in the app and that gateway reports limits, Settings > Usage gained a card named "Your usage limits" with session and weekly usage limits. The card leaves spend limits out.